Unexpected thinking blocks started showing up in responses for a podcast app's episode-title generator right after it moved from Claude Sonnet 4.6 to Claude Sonnet 5. Apart from the model, the request is untouched, and it never mentioned thinking.

The omission is the cause. Adaptive thinking is on by default on Claude Sonnet 5, so any request lacking a `thinking` field runs with it. On Claude Sonnet 4.6, that same request ran without thinking. To switch thinking off entirely on Claude Sonnet 5, the developer passes this in the Claude API request:

```text
thinking: {type: "disabled"}
```

Before disabling it, trying thinking on with a lower level of the effort parameter is worthwhile for workloads that previously ran with thinking off. If thinking stays on, `max_tokens` needs another look, because it limits thinking plus response text.